Facing an empty file, a marketing coordinator named Dele has no idea how to lay out the directions he wants Claude to follow. Anthropic's "The Complete Guide to Building Skills for Claude" recommends a template for `SKILL.md`, the required main file of a skill. It is meant to be adapted, with the bracketed parts replaced by the author's own content. In outline it looks like this:

```markdown
---
name: your-skill
description: [...]
---

# Your Skill Name

## Instructions

## Examples

## Troubleshooting
```

The frontmatter at the top carries `name` and `description`. A top-level heading gives the skill's name. Three sections follow: Instructions holds the steps, Examples holds common scenarios, and Troubleshooting holds error cases. Dele copies the outline, writes his own description in place of `[...]`, and fills each section with material from his campaigns.